Developers who want external tools and services in their application, but do not want to manage each message exchanged with the servers that provide them, can leave that work to a dedicated component. Under the Model Context Protocol (MCP), this component is the MCP client. It sends and receives the protocol messages on the application's behalf, which keeps the developer's attention on the logic of the application itself.